**Which credential change restarts the tunnel pods?**

Two credentials get replaced over the life of a Helm-deployed MCP tunnel, a Claude Platform feature in research preview, and they take effect differently. A renewed server certificate is picked up without a Deployment restart, after automatic and manual renewal alike, because the proxy hot-reloads it from the mounted Secret. A tunnel token rotated by hand, on an install without programmatic access, takes two actions: update the `mcp-tunnel-token` Secret, then restart the Deployment with `kubectl -n mcp-tunnel rollout restart deploy/mcp-tunnel`.